Whether cached tool definitions and a cached system prompt outlive a new effort level depends on which Claude model serves the request. They can be missed on Claude Fable 5, Claude Mythos 5, Claude Opus 5, Claude Sonnet 5 and models older than those, while the remaining models retain them. No model guarantees the same for messages, which can miss either way. The Claude API setting behind this split is top-level effort, changed from one request to the next.